Organizations that operate in Europe or serve European patients can face extensive obligations covering risk management systems, data governance, technical documentation and human oversight, together with robustness, accuracy and cybersecurity. These obligations apply when a life sciences AI system is among those classed as "high-risk," a label given to certain systems rather than all of them. According to Anthropic's Enterprise AI Transformation Guide for Life Sciences, the law making that classification is the EU AI Act.